For standard development operations such as running shell commands, editing files, or controlling a desktop or browser, a developer on the Claude API doesn't need to design a custom schema. Anthropic publishes trained-in schemas for these jobs, and that training is what makes calls to them reliable. Running the operation remains the application's responsibility. This category is known as Anthropic-schema client tools.